Getting most tokens onto the cheaper of two rates is a goal that a Claude application can reach by two common routes. Either route starts from the same pair, one frontier model and one lower-cost model. On the first, hard decisions are escalated from one model to another; on the second, bulk work is delegated to lower-cost models. These routes are the executor-advisor and orchestrator-worker patterns, and Claude Platform groups them under the term multimodel strategies.